Zapier was among the companies that Anthropic named in its article "Eight trends defining how software gets built in 2026," published on January 21, 2026, to show agentic coding patterns in practice. Anthropic reported that Zapier achieved 89% AI adoption across its entire organization. The article also said the company had 800+ agents deployed internally.